**Where's the authoritative list of our wallets in TRES Finance? I also need to know when each was added.**

Organization Wallets answers both needs. The report catalog of the tres-report-advisor skill, in the TRES Finance plugin for Claude Code, describes this report as the "Single source of truth for the wallet inventory" and notes that it also shows when each wallet was added to TRES. Its API type is `INTERNAL_ACCOUNTS` and its category is Reference Reports. The export has one tab, raw_data, with 11 columns, among them Wallet Name, Wallet Address, Platform(s), Status, Type, Total Fiat Value ($), Added Date, Tags and Is Active.